The middleware behind client-side fallback (beta), which retries a refused Claude request on the next model that a developer lists, is included in seven SDKs. They are the ones for Python, TypeScript, C#, Go, Java, PHP and Ruby. In each, the middleware is added to the client with the fallback models and handles beta Messages calls. Names and options per language appear in the Client-side fallback reference.